`system_actor` has one key field, `service`, which is nullable and names the automated process when it is known. In the Claude Compliance API Activity Feed, this `actor.type` value covers automated background processing by Anthropic systems acting with no user or customer credential. It does not capture every Anthropic-run process: one that runs on a user's behalf can be logged as `user_actor` for that user. A `user_actor` activity is thus not always something the user did.